One request can give `claude-opus-5-6` tools from more than one remote Model Context Protocol (MCP) server, each with separate credentials and separate settings. List every server with its URL, name and token, then add one toolset per server that repeats the server's name. In this Messages API body, `defer_loading` applies to the first server alone:

```json
{
  "model": "claude-opus-5-6",
  "max_tokens": 1000,
  "messages": [
    { "role": "user", "content": "Use tools from both mcp-server-1 and mcp-server-2 to complete this task" }
  ],
  "mcp_servers": [
    { "type": "url", "url": "https://mcp.example1.com/sse", "name": "mcp-server-1", "authorization_token": "TOKEN1" },
    { "type": "url", "url": "https://mcp.example2.com/sse", "name": "mcp-server-2", "authorization_token": "TOKEN2" }
  ],
  "tools": [
    { "type": "mcp_toolset", "mcp_server_name": "mcp-server-1", "default_config": { "defer_loading": true } },
    { "type": "mcp_toolset", "mcp_server_name": "mcp-server-2" }
  ]
}
```

This is multi-server use of the MCP connector, which needs an `mcp-client` beta header.